**Q: I already have account-wide instructions set up in Claude. Do I have to pick between those and project instructions or skills? I figured it was one or the other.**

You don't have to pick. Instructions for Claude, project instructions and skills can be used independently or in combination. Relying only on your account-wide Instructions for Claude is a valid setup, and so is using all three. A marketer might keep general communication preferences in Instructions for Claude, which apply to every conversation, describe one campaign in project instructions, which apply only to chats in that project, and use a skill to customize the tone and format of Claude's responses.